No separate cloud-provider relationship is required before a federal or state agency begins using Claude's coding and agentic work capabilities in a FedRAMP High authorized environment. The procurement officer can instead contract directly with Anthropic, and the award can be made on general-availability terms. This procurement route applies to Claude for Government.